Checking a new AI use case against stated company policy only works if the policy's promises and bans have been captured first. In Anthropic's ai-governance-legal plugin, those commitments and prohibitions bind all impact assessments and vendor reviews, and the impact assessment skill compares new use cases with them. For that reason Claude is instructed to pull every one of them out of the AI or acceptable use policy that the user shares at setup. The instruction comes from the cold-start-interview skill in the claude-for-legal repository.